**Is it true that Code with Claude costs nothing to attend? And if so, could anyone just turn up in Tokyo?**

The first part is true: Anthropic states that both in-person attendance at its Code with Claude developer events and livestream access are free. Free did not mean open entry, though. Space is limited, and attendance was by application. Anthropic's page for Code with Claude Tokyo, scheduled for 10 June 2026, said that applications were closed and that accepted attendees would be notified by email in early April. The livestream was handled through registration, and the same page invited people to register for access and receive details closer to the event.